**Beginner question: after Claude calls a tool, what exactly goes into the assistant turn of my next request now that progress updates are on?**

Everything Claude returned. Progress updates (a Messages API beta, `thinking-display-updates-2026-08-18`, enabled with `thinking.display` set to `"updates"`) are notes Claude writes between tool calls, and they arrive as thinking blocks. Treat them as you would any thinking block, and add the entire response to `messages`. In Python:

```python
messages.append({"role": "assistant", "content": response.content})
```

Then add the user turn that holds your `tool_result`. Keeping the block matters because the text you can read in it is only a summary. Returning the block is what gives Claude its full note on the next request.